**Q: One old instance behind our load balancer still answers `server/discover` with `-32601`. That only hurts whoever lands on it, doesn't it?**

It can hurt everyone. If any instance of your MCP server responds to `server/discover` with an error such as `-32601`, Claude can stop using the experimental `io.modelcontextprotocol/files` extension with your server, even for other accounts, for about a day after the last error. File transfers for your Claude connector may therefore stay off for a while after you fix the instance.

Two responses don't stop file transfers for other accounts: error `-32022`, which you send to accounts that don't have MCP revision 2026-07-28, and a `401` for a missing or expired token. Update the old instance so that every instance answers in the same way.